**I'm building an error table for our service. Which failures will Anthropic's Java client actually try again?**

The Anthropic Java SDK retries five kinds of failure when calling the Claude API:

* Connection errors and timeouts
* 408 Request Timeout
* 409 Conflict
* 429 Too Many Requests
* 5xx server errors

By default each of these gets up to two retries, for three attempts overall. Add one footnote to your table: when a response carries an `x-should-retry` header set to `true` or `false`, the SDK obeys that header in place of the status code. The list describes the status-based rule, which that header can override.